How many beta headers does a Claude API request need when its history reveals a deferred tool by reference, defines another tool in full inside a message, and later withdraws one? For those tool changes, a single header is enough. Sending `mid-conversation-tool-changes-2026-07-01` in addition is unnecessary, because changes by reference and changes by value are both covered by `inline-tools-2026-09-15`.